**When creating a federation rule through the Claude API, do I identify the service account by name? I saw `service_account_name` in a response.**

Identify it by ID. In a request to `POST /v1/organizations/federation_rules`, the `target` object is the identity that tokens minted through the rule act as, and it is currently always a service account. You send its tagged ID and the type:

```json
"target": {
  "service_account_id": "svac_01SDCCSbTxrXDpWc1phhtcfK",
  "type": "service_account"
}
```

The `service_account_name` field you noticed shows up in the response, where `target` carries it alongside `service_account_id` and `type`. When reading a returned `target`, check `type` before the other fields. The service account must already exist in the same organization as the rule, and an invalid reference is rejected with 400.